The `interact` tool of the view-pdf skill, in Anthropic's pdf-viewer plugin, has four annotation actions:

```
add_annotations
update_annotations
remove_annotations
highlight_text
```

`add_annotations` adds markup. `update_annotations` modifies existing annotations and requires both the id and the type. `remove_annotations` deletes annotations given an array of ids. `highlight_text` finds text automatically from a query and highlights it, and the skill prefers it over manually specified rects for text markup.